**`$.ui.toast` lines in the Claude Code debug log**

The debug log shows whether a Claude Code mod's `$.ui.toast` call ran in an interactive terminal session. Start the session with `claude --debug` to get one. A call that ran leaves a line with the mod's name and the toast's text:

```text
$.ui.toast (first-mod): build finished
```

If no such line exists, search for one explaining why Claude Code refused the call:

```text
first-mod: $.ui.toast dropped: timeoutMs is a whole number of ms, 1 to 60000
```